"Does the signing credential go into the Android build or onto my machine?" Tobias runs the backend for a small language-tutoring company, and a colleague writing the phone app had asked him to pass along everything Zoom had issued.

He should keep this one on his side. The Zoom plugin, a partner-built Claude plugin in Anthropic's knowledge-work-plugins repository, has a Video SDK Android reference that marks `ZOOM_VIDEO_SDK_SECRET` as "Yes (server only)". The variable is required, but only the server holds it. Its job is token/JWT signing, meaning it signs the token, and the same reference says the resulting `VIDEO_SDK_TOKEN` is generated server-side.

Tobias finds the value in Zoom Marketplace -> Video SDK app -> App Credentials, sets it as `ZOOM_VIDEO_SDK_SECRET` on the backend, and leaves it out of the Android app's configuration.